**Recovering from a Zoom 429**

To recover from Zoom's "Rate limit exceeded" error, a Team Chat app can retry with exponential backoff, pausing longer after each status 429. Only 429 triggers a retry; other errors propagate at once. The pause is `Math.pow(2, i) * 1000` milliseconds for attempt `i`, and once the default 3 attempts are spent the code throws 'Max retries exceeded'. The Zoom plugin's Team Chat troubleshooting guide in anthropics/knowledge-work-plugins implements this as `retryWithBackoff`:

```javascript
async function retryWithBackoff(fn, maxRetries = 3) {
  for (let i = 0; i < maxRetries; i++) {
    try {
      return await fn();
    } catch (error) {
      if (error.status === 429) {
        const delay = Math.pow(2, i) * 1000;
        await new Promise(resolve => setTimeout(resolve, delay));
      } else {
        throw error;
      }
    }
  }
  throw new Error('Max retries exceeded');
}
```